**Interview questions: authenticating a Python application to the Claude API**

These prompts suit a candidate who lists the Anthropic Python SDK on their CV. Each comes with what a strong answer contains.

**"Here are two constructors. How do they differ?"**

```python
import os
from anthropic import Anthropic

a = Anthropic()
b = Anthropic(api_key=os.environ.get("ANTHROPIC_API_KEY"))
```

A strong answer says that they pick up the same key. The second line spells out the default value of `api_key`, so the argument can be dropped.

**"Where would you keep the key on a development machine?"**

Listen for a `.env` file used with python-dotenv, holding `ANTHROPIC_API_KEY="my-anthropic-api-key"`. The candidate should give the reason too: the key stays out of source control.

**"Your admin issues a service account key scoped to the whole organization. Does anything change?"**

Yes. Requests made with such a key should carry the workspace ID in a request header named `anthropic-workspace-id`. The rule covers personal keys with organization scope as well. Give extra credit if the candidate knows that the Python SDK lets you select the workspace per request.

**"Is an API key in an environment variable the only way in?"**

No. The Claude API has several authentication options, and Workload Identity Federation is among those available when using the Python SDK. Naming it is enough for this round.

**Scoring hint.** Candidates often merge the first and third answers and assume that a key in the environment is the whole setup. Ask what the key is scoped to, and see whether they bring up the workspace header unprompted.